Dmitri, a site reliability engineer, asks for token usage beginning at 09:37 UTC, the minute of a deploy, and the row he gets back says it begins at 09:00. This is how the Claude API's Get Token Usage By Dimension endpoint (`GET /v1/organizations/analytics/usage`) reports periods. Each row's `starting_at` is the inclusive start of the period the row covers, as an RFC 3339 UTC timestamp. With no time bucket, it is the requested `starting_at` rounded down to the hour, so `2026-09-01T09:37:00Z` comes back as `2026-09-01T09:00:00Z`. When `time_bucket_width` is set, which splits the range into time buckets, it is the start of that row's bucket. Dmitri should label his graph from each row's own `starting_at`.

The beta endpoint needs an Admin API key or a key with the `read:analytics` scope, and organizations with HIPAA readiness enabled receive a 400 error.